**Q: I pointed Claude Code's self-hosted Agent Proxy at a Google Cloud secret without a version, expecting it to default to the newest. Now it won't start. What's wrong?**

The version is required, and the proxy doesn't start when the value omits it. In the proxy's secrets file, the `material` value for Google Cloud Secret Manager has the form `gcp-secretmanager:projects/<project>/secrets/<secret>/versions/<version>`. The version is a number or an alias such as `latest`:

```yaml
example-api-token:
  material: gcp-secretmanager:projects/my-project/secrets/example-api-token/versions/latest
  allowed_hosts: [api.example.com]
```

The proxy also needs outbound 443 to `secretmanager.googleapis.com`. That connection works through Private Google Access.